**Q: We run our load balancers dual-stack. As long as the ALB in front of Claude apps gateway is internal, that should count as private, shouldn't it?**

No, make this one IPv4-only. An internal dual-stack Application Load Balancer (ALB) publishes public-range AAAA records, and the `/login` private-network check rejects those. The worked AWS example for Claude apps gateway, the private HTTPS endpoint that Claude Code developers sign in to, therefore passes `--scheme internal --type application --ip-address-type ipv4`:

```bash
ALB_ARN="$(aws elbv2 create-load-balancer --name claude-gateway \
  --scheme internal --type application --ip-address-type ipv4 \
  --subnets $PRIVATE_SUBNETS --security-groups "$ALB_SG" \
  --query 'LoadBalancers[0].LoadBalancerArn' --output text)"
```

Here `$PRIVATE_SUBNETS` holds your private subnets and `$ALB_SG` the load balancer's security group. The command comes from an example for customer-managed infrastructure rather than a supported production deployment.